Lena maintains an accounting assistant with a helper that finds the right tool for a task. Today the helper replies with a sentence such as "try the invoice one", and she would rather point at the tool in a structured way. The Claude API's beta Messages endpoint defines a `tool_reference` block (`BetaToolReferenceBlockParam`) that can be included in the `content` array of a `tool_result`, the block that returns a tool's output. It has `type: "tool_reference"` and a `tool_name` of 1 to 256 characters matching `^[a-zA-Z0-9_-]{1,256}$`, so the name may hold only letters, digits, underscores and hyphens. A `cache_control` field is optional.

```json
{
  "type": "tool_result",
  "tool_use_id": "call_finder_2",
  "content": [
    {"type": "tool_reference", "tool_name": "create_invoice"}
  ]
}
```